**Managing Claude Platform workspaces from Python**

A workspace is a division inside a Claude Platform organization that separates projects, environments or teams. Workspaces and organization members are managed at the organization level, and the programmatic route is the Admin API. It can create, list and archive workspaces, and it can add, update and remove workspace members.

In the Anthropic Python SDK, these endpoints live under `client.organization.workspaces`. Other SDKs spell the path in their own style: C# and Go write `client.Organization.Workspaces`, Java and Rust write `client.organization().workspaces()`, and PHP writes `$client->organization->workspaces`.

With an Admin API key stored in the `ANTHROPIC_API_KEY` environment variable, the three workspace operations look like this:

```python
import anthropic

client = anthropic.Anthropic()

# Create
workspace = client.organization.workspaces.create(name="Production")
print(f"id: {workspace.id}")
print(f"name: {workspace.name}")

# List
for workspace in client.organization.workspaces.list(limit=10, include_archived=False):
    print(f"{workspace.id}: {workspace.name}")

# Archive
workspace = client.organization.workspaces.archive("wrkspc_01JwQvzr7rXLA5AGx3HKfFUJ")
print(f"id: {workspace.id}")
print(f"archived_at: {workspace.archived_at}")
```

The `create` call takes a name and hands back an object carrying `id` and `name`. The `list` call returns something you iterate over, and the loop requests further pages by itself. For that reason `limit=10` means ten workspaces per page, and the loop can print far more than ten lines. The `archive` call takes the workspace ID as its argument, and the workspace it returns exposes `id` and `archived_at`. Archiving cannot be undone, so check the ID before you run that last call.